**Our pipeline fetches a Claude Tag Bundle's lists in the morning, waits for approval, and applies the change in the afternoon. Any danger in that gap?**

Yes. An update through the Claude Tag API (beta, Claude Enterprise organizations only) removes every repository that is missing from a list you send. If someone adds a repository to the Bundle in claude.ai between your read and your update, the list built in the morning doesn't contain it, and sending that list removes it.

Say the read returned `["acme-labs/*", "acme/api"]`, and a colleague added another repository to the write list at noon. An afternoon update with `repositories=["acme-labs/*", "acme/api", "acme/web"]` drops the colleague's addition. Read the lists again after approval and build the update from that result.